**`CLAUDE_CODE_OTEL_CONTENT_MAX_LENGTH` in Claude Code**

`CLAUDE_CODE_OTEL_CONTENT_MAX_LENGTH` sets the content limit for Claude Code's OpenTelemetry output: the maximum length of content-bearing attributes such as model responses, tool content, system prompts and raw API bodies. It is measured in UTF-16 code units and counts the truncation marker. The default is 61440 (60 KB), sized for backends that cap attribute values at 64 KB. Raise it only if the backend accepts larger values; lower it to reduce telemetry volume.

```bash
export CLAUDE_CODE_OTEL_CONTENT_MAX_LENGTH=262144
```